Where does a diagram go after Claude generates or updates it in a user's Eraser workspace? It is saved to that user's Eraser account, and it can be accessed from the Eraser app. The same holds for documents and files, since the promise covers all changes. This is the behavior stated by the Eraser listing in the Claude marketplace, at claude.com/marketplace/plugins/eraser.